An agent that can no longer start sessions after self-hosted Claude Managed Agents moves past 0.17.0 may have a custom tool with a disallowed name. Later releases reject custom tool names that begin with `ant__`. The repair is a new version of the agent with the tool renamed, which coordinators and clients must then reference. While sessions from before the rename are still open, client code needs to accept either tool name.